To get comparable deals out of a connected CRM, a salesperson tells Claude what "comparable" means and what questions the comparison should answer. Industry, company size, deal value, the product of interest and the buyer's concerns define the current opportunity. The questions might cover typical duration, usual closing price, recurring issues and colleagues worth consulting, perhaps limited to deals closed in the last year or two. Together these details make up a deal preparation prompt for Claude.